The organization service account Workspaces endpoints are a group in the Claude API's beta API reference, and the group has three operations. Add Workspace To Service Account attaches a workspace to a service account. List Workspaces For Service Account returns the workspaces tied to one. Remove Workspace From Service Account detaches a workspace. All three paths begin with the same prefix:

```
/v1/organizations/service_accounts/{service_account_id}/workspaces
```